Migrations, launches and research efforts are the named use cases for one plugin in the Claude plugin marketplace, along with any other initiative whose multiple workstreams are tracked over time. For projects of this kind, the plugin produces a tabbed status page and publishes it as an artifact on claude.ai. Its name is Project Artifact.